The `doctor` command is the Docker Compose way to check a Claude Enterprise MCP tunnel client's connection to Anthropic while diagnosing a failed request. It is given in the troubleshooting case "The tunnel client never connects". Follow the case for its result, even when that result is a pass. Helm installs use pod status instead: check that each pod is Ready, a state that takes at least one connection.